When a developer's app is meant to run inside the Zoom client, the relevant material is the in-client app model and its APIs. The Query Routing Playbook of the Zoom plugin, a partner-built Claude plugin in Anthropic's knowledge-work-plugins repository, captures this case with the signal "App runs inside Zoom client". It is kept distinct from embedding full meetings or webinars, which goes to `zoom-meeting-sdk`. For in-client apps, the skill Claude routes to is `zoom-apps-sdk`.